**One idea per round**

"One idea per round" is a rule for hill-climbing a Claude-powered app, where each round applies a change and re-runs a fixed eval. An idea is a single hypothesis about why cases fail. Its patch may touch several places and still count as one. The rule excludes stacking unrelated edits, because a bundle that helps doesn't reveal which part did the work, and a bundle that hurts doesn't reveal which part to revert.